**I resumed an agent that risk detection had paused on our self-hosted Managed Agents server, and now it's paused again. Doesn't resuming exempt it?**

Resuming doesn't grant an exemption. Risk detection can pause agents automatically according to a rule, and an agent that still meets that rule can be paused by the next check, even though it was just resumed.

A repeat pause therefore means that the agent continues to match the automatic pause rule. Review that rule to see why the agent qualifies. Each time risk detection pauses the agent, only an administrator can resume it.